When an event-planning customer cancels a conference, the app should tear down the session that was comparing hundreds of venue proposals. The developer needs an order of steps that doesn't collide with work in progress.

The comparison is a dynamic workflow run in Claude Managed Agents (beta), meaning many-piece work that the agent spreads over threads. Close the runs before archiving or deleting:

1. Send a `user.message` asking the agent to stop its runs, or wait for each run's `workflow_run.status_ended`. No event you send ends a run directly, and a paused run might not end by itself.
2. Wait until the session is `idle`.
3. Send the archive or delete request.

The message in step 1 returns 400 while the session is `idle` with `budget_reached`, until you raise or remove the budget. With `requires_action`, answer the waiting calls first.